Before approving a new feature, the finance lead at a podcast-research startup asks a pointed question: if a week-long research chat is boiled down to a summary that rides along with every later message, does the company pay for the summarizing each time?

With on-demand compaction on the Claude API (beta on select models, header `compact-2026-09-04`), the answer is no. The app sends one request with `"compaction": {"type": "summarize"}` and receives a signed `compaction` block that stands in for the older messages. That one summarization call is billed like any ordinary request and counts against rate limits the same way. It appears in `usage.iterations` as the `compaction` entry. Including the block in subsequent requests brings no further compaction charge, so the compaction cost to budget for is the summarization calls themselves.